**How to create a custom subagent in Claude Code and follow its progress**

A subagent in Claude Code is a worker inside your session that handles a side task in its own context and sends back a summary. It suits jobs that would otherwise fill the main conversation with search results, logs, or file contents you won't look at again. A custom subagent is one that you define as a reusable specialist, with control over which tools it can use.

1. **Create it.** There are two routes. You can ask Claude to make the subagent, describing the specialty and the tools it should have, or you can edit the files directly in either of these directories:

```
.claude/agents/
~/.claude/agents/
```

2. **Change it when needed.** Editing follows the same two routes as creating: ask Claude for the change, or open the file in one of those directories yourself.

3. **Check on it by name.** Suppose a subagent named `log-reader` is running in the background of the current session. Type the at sign and the first letter of the name to see its status:

```
@l
```

This shortcut applies to named background subagents in the session you are in.

4. **Act on it from the task list.** Run `/tasks` when you want to do more than look. Everything running in the background of the current session is listed, and each item can be checked on, attached to, or stopped. If `log-reader` has already finished, it still shows up, because `/tasks` includes finished subagents.

Running several subagents at once multiplies token usage.